Programmatic tool calling changes the meaning of a Claude API `tool_use` response that shows a server call without a result. An ordinary waiting server tool has not started. Here, code in the `code_execution` tool is already running and is paused until your `tool_result` blocks resume it. The client `tool_use` block comes from that code, and its `caller` field names the `code_execution` block that called it. The follow-up request must also pass back the `id` from the response's `container` field.